**Counting Activity Feed events in a SIEM rule: any prep needed?**

*Want a threshold alert on Security posture changes. Just count rows?*

Deduplicate first. Before a SIEM rule counts activities from the Compliance API Activity Feed, reduce them to one per `id`, so that the number reflects distinct activities rather than stored rows. Anthropic's sample rule for bursts of attestation changes does this by counting distinct `id` values:

```sql
type == "org_security_control_attestation_updated"
AND actor.type == "user_actor"
| group by organization_uuid, actor.user_id over a sliding 1 hour of created_at
| where count(distinct id) >= 10
```

That query is pseudocode in no particular language, and its 10 and 1 hour are example values. Apply the same deduplication to any counting rule you write.